**InfoTrack plugin for Claude: which tools are for organisations?**

Five of the InfoTrack plugin's tools carry the `asic_mcp__` prefix and have "organisation" in their names. Two are lookups, one with "name" and one with "number" in its identifier. Two begin with "order", for an organisation extract and an organisation relational extract. The fifth begins with "fetch" and refers to an organisation extract order. The exact identifiers are:

```
asic_mcp__lookup_organisation_name
asic_mcp__lookup_organisation_number
asic_mcp__order_organisation_extract
asic_mcp__order_organisation_relational_extract
asic_mcp__fetch_organisation_extract_order
```

Each identifier spells "organisation" with an s and has two underscores after `asic_mcp`.